**Hours into a Claude Code session in auto mode, I got "was not reviewed and did not run". Should I be fixing something?**

You may not need to do anything. The conversation became too long for auto mode's classifier to check the action, so Claude Code didn't run it and gave Claude this message:

```text
<tool> was not reviewed and did not run: the conversation is too long for auto mode's classifier. Claude Code will try to compact the conversation before the next request; if this action is still needed after that, issue it again and it will be reviewed normally.
```

Claude Code attempts to compact, or shorten, the conversation ahead of the next request. Claude can then reissue the action for a normal review. When that compaction succeeds, nothing is required from you.